A developer adapting a research workflow for his firm wonders whether he needs extra data requests to fill in percentages like how fast sales grew or how much of each dollar became gross profit. In the equity research reference of the S&P Global plugin's tear-sheet skill, found in the `anthropics/financial-services` repository, the answer is no. The instruction to Claude reads: "Compute derived metrics (growth %, margins) from raw data rather than querying separately."

The raw inputs come from the historical financials query, which asks for revenue, gross profit, EBITDA, net income, EPS, free cash flow, total debt and cash over four fiscal years and writes the raw values to `/tmp/tear-sheet/financials.csv`. Revenue Growth %, Gross Margin % and EBITDA Margin % in the 3-year Financial Summary are then calculated from those figures. S&P Global provides the skills as-is and says LLM outputs should always be verified.